**Q: Longest single pause in the Claude Messages API browser toolset? And is it milliseconds?**

Thirty seconds, and the unit is seconds rather than milliseconds. The `wait` action, with input type `BrowserWaitInput`, pauses for the number in its `duration` field. That number has a minimum of 0 and a maximum of 30. A five-second pause is written as:

```json
{"duration": 5}
```

Someone thinking in milliseconds might write 5000, which is far above the maximum of 30. The call itself comes in a `BrowserWaitToolUseBlock` with `name: "wait"` and `toolset_name: "browser"`, and its input can also carry an optional `tab_id` naming the tab to act on.